**I grouped chat project usage by RBAC group and the rows add up to more than our org total. Bug?**

No, that follows from how attribution works. When you send `group_by[]=rbac_group_id` to the Claude API's Get Chat Project Usage endpoint (`GET /v1/organizations/analytics/apps/chat/projects`, Claude Enterprise plan, `read:analytics` key), a user is attributed to every group they held at any point during each covered UTC day. Someone who belonged to two groups that day, or who moved from one to another partway through it, counts under both.

The grouped rows are therefore not an exclusive partition of your users, and their sum can exceed organization-level totals. Use them to compare groups, not to reconstruct the organization's total.